**`ResultError`**

`ResultError` is the exception that the Claude Agent SDK for Python raises to calling code when a run ends with a terminal error result. Exceeding `max_turns` (the cap on the agentic loop) or `max_budget_usd` (the cap on spend) produces such a result along with a non-zero CLI exit. The exception carries the result's subtype, which is `error_max_turns` or `error_max_budget_usd` for these two bounds. It is imported from the SDK package:

```python
from claude_agent_sdk import ResultError
```